Before drafting a wedding itinerary, an event-planning app checks how large the request will be. The number never moves to reflect the stronger model that gets consulted partway through, and the developer suspects a bug.

This is expected on the Claude API. With the beta advisor tool (type `advisor_20260301`, header `advisor-tool-2026-03-01`), an executor model does the work and consults an advisor model. Token counting on such a request returns just the executor's input tokens for its first iteration.

To approximate the advisor's side, count the same messages again with `model` set to the advisor. In Python:

```python
client.beta.messages.count_tokens(
    model="claude-opus-5-6",
    messages=messages,
)
```

The equivalents are `client.beta.messages.countTokens()` in TypeScript, `ant beta:messages count-tokens` in the CLI, and `POST /v1/messages/count_tokens` with curl. The result is a rough estimate. Actual advisor token counts appear afterward in the response's `usage.iterations` array.